A Slack Enterprise Grid changes the first response to an empty channel lookup in the Claude Tag API, the beta for Claude Enterprise organizations that manages Claude in Slack. When filtering by Slack's workspace and channel IDs yields nothing, a Grid user searches for the channel under the Grid's ID before doing anything else. Outside a Grid, the remedy is setting up the channel, the step that gives it the `slch_` ID used to update its settings.